**Motion Creative Analytics: An Overview of the Plugin**

Motion Creative Analytics is a plugin listed in the Claude marketplace. It links Claude to a user's Meta ad data so that Claude can analyze Meta ad creative and competitor ad libraries. The listing's own summary line reads: "Analyze your Meta ad creative & competitor ad libraries."

The plugin is built for marketers. Motion describes its purpose as helping marketers "make faster, data-driven decisions about what to create next." The work it supports falls into two areas, one looking inward at a marketer's own campaigns and one looking outward at the market.

Inward, Motion says the plugin analyzes creative performance across campaigns. That includes surfacing the top performers, spotting creatives that are declining, and helping the user understand what is working and why.

Outward, Motion says users can research the ad libraries of competitors to find trends and inspiration.

Motion's listing also names three kinds of material the plugin gives access to: demographic breakdowns, creative transcripts and performance reports. Among the tools the plugin exposes are get_demographic_breakdown, get_creative_transcript and get_reports.

A marketer who adds Motion Creative Analytics to Claude therefore gets, by Motion's account, a way to examine Meta ad creative at the campaign level, compare it against what competitors are running, and use both to decide on the next piece of creative.